**`output_schema` in the Ruby MCP SDK**

`output_schema(...)` is a class-level declaration in the Ruby SDK for the Model Context Protocol (MCP), the `mcp` gem at 1.6.0 or higher. Placed in a class that subclasses `MCP::Tool`, it states the shape of the tool's structured result. It takes JSON Schema-style `properties:` and `required:` arguments, the same form that `input_schema(...)` uses. A tool that declares one must return conforming structured content, although error results are exempt from that validation.

```ruby
class GetAlerts < MCP::Tool
  tool_name "get_alerts"
  output_schema(
    properties: {
      alerts: { type: "array", description: "Active alerts, empty if there are none" }
    },
    required: ["alerts"]
  )
end
```